**Keeping an Owner's token out of CI logs and process lists**

An Owner's claude.ai OAuth token, needed to create or delete Claude Code self-hosted environments, should stay out of build logs, the process list and curl's arguments. Feeding the `Authorization` header through stdin achieves that. Check the curl version first: releases before 7.55 read the placeholder as a literal header, and the request goes out unauthorized. Self-hosted environments are a Team and Enterprise public beta. The technique pairs the here-string `<<<"Authorization: Bearer $ADMIN_TOKEN"` with the curl option `-H @-`.